Catching stress while it is happening, and responding right then, is the purpose of an iOS app made by Kostiantyn Vlasenko. The app reads stress signals from a person's own devices in real time, and when help is needed most it offers a guided mindful breathing exercise, for example box breathing. Anthropic's May 1, 2026 profile describes it as a tool for science-backed stress management. Its name is Respiro.